Three tools supply background when a knowledge base article starts from a ticket. The project tracker shows whether a related bug or feature request exists. The knowledge base reveals whether a similar article is already published, informing the choice to update or create new. The support platform provides the thread, resolution, and internal notes. Anthropic's customer-support plugin instructs Claude to make these lookups in its `/kb-article` skill, on the condition that the input includes a ticket reference.